The `anthropic-allowed-org-ids` header holds the list of allowed organization IDs on a network that uses tenant restrictions. Before anyone starts setup for Claude centralized management (beta on Enterprise plans), the parent organization ID must be added to that list, and the IDs already there must be kept. Without the parent ID, parent owners and admins on that network can't manage the parent console. The child organizations administered by the person starting setup also need to be on the list, or setup may fail.